**A cleanup script that can't remove access**

Tomás, an IT engineer at an architecture firm, wrote a script that lists who can use a drafting Plugin built by one of the architects. He now wants the same script to take access away from a team that has moved to another project. The Claude Plugins API won't do that part. Shares, meaning the grants an owner gives on a member-owned Plugin, are read-only in this API. Members give and withdraw them in claude.ai.

His script can still report. `GET /v1/organizations/plugins/{plugin_id}/shares` lists the shares, and every one of them was given by the Plugin's `owner`. That tells Tomás whom to contact: he sends the architect the list, and the architect withdraws the share in claude.ai. The Plugins API is available to Claude Enterprise organizations only.